**Q: Which fields describe an OAuth login for an MCP server in a Managed Agents vault? Go SDK.**

Use `anthropic.BetaManagedAgentsMCPOAuthCreateParams`, passed by pointer as the `OfMCPOAuth` variant of `Auth` when calling `client.Beta.Vaults.Credentials.New` (beta namespace). A vault is the Claude Managed Agents store for MCP server credentials. Four fields describe the login:

```go
oauth := &anthropic.BetaManagedAgentsMCPOAuthCreateParams{
    MCPServerURL: "https://mcp.slack.com/mcp",
    AccessToken:  "xoxp-...",
    ExpiresAt:    anthropic.Time(time.Date(2026, time.April, 15, 0, 0, 0, 0, time.UTC)),
    Refresh:      refresh, // anthropic.BetaManagedAgentsMCPOAuthRefreshParams
}
```

`MCPServerURL` names the server that the credential is for, Slack's MCP endpoint in this case. `AccessToken` is a plain string at creation. `ExpiresAt` takes a `time.Time` wrapped in `anthropic.Time(...)`. `Refresh` holds the token refresh settings, such as the token endpoint, client ID and refresh token.